`chat_channel:read` is a Zoom scope, meaning a permission granted to an app, and it matters when an integration lists channels through the Zoom Team Chat API. The team-chat skill of the Zoom plugin for Claude, found under partner-built in Anthropic's knowledge-work-plugins GitHub repository, records it as a pitfall: many "can't list channels" issues come from this scope being absent. The skill's word is many, not all, so a missing `chat_channel:read` does not explain every listing failure.